# Schema review: a table for verified Access Transparency events

A developer proposed this SQL table for events pulled from the Claude Platform Activity Feed and checked against the organization's transparency log (beta, read through the Compliance API):

```sql
CREATE TABLE access_events (
  event_json   TEXT NOT NULL,
  leaf_index   INTEGER,   -- from transparency_log_leaf_index
  row_verified BOOLEAN    -- true when leaf_index is present
);
```

**Keep `leaf_index`, and allow zero.** The field `transparency_log_leaf_index` is the event's position in the log, and counting starts at 0. Anthropic appends an event to the log once it is eligible for the feed and serves it only afterward.

**Change when the flag is set.** An index is a pointer. The flag should turn true only after an inclusion proof verifies, meaning the event is shown to sit at that position under a checkpoint (the signed statement that commits to the log's contents).

**Rename the flag.** `row_verified` claims too much. What the log stores is a leaf, a deterministic serialization of the event's documented fields. Verification shows that the leaf fields you hold match Anthropic's committed bytes exactly. A served field that belongs to no leaf version, such as `workspace_uuid`, sits in `event_json` without any proof behind it. So does a field added to events later, until a leaf version takes it in. `leaf_fields_verified` is accurate.

**Add storage for checkpoints.** The table keeps none, yet a held checkpoint is what exposes later change. The log only grows, so checking against that checkpoint fails when a committed event has been deleted or rewritten, or when a different history is served. Nothing can be slipped into history you already verified.